The Conventions and Architecture sections of the example CLAUDE.md in Claude Academy's AI-native SDLC playbook describe an insurer's customer portal to Claude Code, which reads the file each session. claims-core is the older internal system holding the claims.

```markdown
## Conventions
- claims-api is Python 3.12 and FastAPI. portal is TypeScript and React.
- Every endpoint needs a test in claims-api/tests.
- Dates cross the API as ISO 8601, never as formatted text.
## Architecture
- portal/ is the customer site, claims-api/ is its backend, and
  intent/ holds the intent.md, spec.md and plan.md for each change.
- Only claims-api talks to claims-core. The portal never calls it.
- claims-core allows 50 requests a second. Cache reads; never poll it.
```